**How can I see what Claude is thinking after each tool result in the Messages API?**

Set `display` to `"summarized"` inside the `thinking` parameter. In the Python SDK, on a model such as `claude-opus-5-6`, pass this argument to `client.messages.create`:

```python
thinking={"type": "adaptive", "display": "summarized"}
```

Then look at the thinking blocks in every response of your tool loop, not just the first. The reasoning between calls is known as interleaved thinking, and it is part of adaptive thinking. When a request carries a tool result back to Claude, the response to that request can open with thinking about the result. It won't necessarily do so, since with adaptive thinking Claude determines which results need more thought.